Law&Company, the maker of the Claude-powered legal assistant SuperLawyer, sees AI as key to democratizing legal services in South Korea. At the time of Anthropic's case study, it planned to build on SuperLawyer's success by extending Claude's capabilities across its product suite. The plan included LawTalk, its legal portal with 1.3 million monthly visitors, and Big Case, its legal information service.